**Four reasons Anthropic sends a compliance review notice**

Anthropic may want a response to specific cases, may be warning an organization, may have a question for it, or may be reporting an action already taken, such as a suspension. These map to the values `response_requested`, `warning`, `question` and `action_taken`. For a requested response, the cases are those in the notice's `case_ids`. In the Claude API's beta Compliance API, the value is the `type` inside the notice's `kind` object, returned by List Review Notices (`GET /v1/compliance/review/notices`).